**Q: `enable_count` had values yesterday, then I added `group_by[]=rbac_group_id` and it's null on every row. Bug?**

That's intended. In the Claude API's Get Skill Usage response (`GET /v1/organizations/analytics/skills`, Claude Enterprise plan, `read:analytics` scope), `enable_count` is the org-wide number of distinct accounts that enabled the skill on the requested day. It covers claude.ai only and is the skill analog of plugin `install_count`. An org-wide count would mislead on per-cut rows, so it is null whenever `group_by[]` or `filter[]` scopes the request to `user_id`, `rbac_group_id` or `product`.

It is also null when enable reporting is not enabled for the organization, and in date-range rollup mode (`starting_date`/`ending_date`), because summing days would double-count members who enable the skill on more than one day. Query a single `date` without those cuts to see it.